# Incident write-up: blank answers from a Python service on Claude Sonnet 5.6

This illustrative incident concerns a Python service that had used Claude Sonnet 4.6 with `thinking={"type": "enabled", "budget_tokens": 10000}` and `max_tokens=16000`.

**The change.** Because Claude Sonnet 5.6 rejects thinking budgets, the call was correctly rewritten with adaptive thinking, and with effort placed in `output_config` rather than in `thinking`:

```python
response = client.messages.create(
    model="claude-sonnet-5-6",
    max_tokens=16000,
    thinking={"type": "adaptive"},
    output_config={"effort": "medium"},
    messages=[{"role": "user", "content": "..."}],
)
```

An engineer later raised effort to `max` without comparing levels.

**First cause.** One helper read `content[0].text`. Any Claude Sonnet 5.6 response can begin with `thinking` blocks, and the helper broke when one came first.

**Second cause.** Thinking on Claude Sonnet 5.6 is billed as output and counts toward `max_tokens` (`maxTokens` in Java and PHP, `MaxTokens` in C# and Go). Some responses ended with `stop_reason: "max_tokens"` before any text existed, and nothing looked at the stop reason.

**Repair.**

```python
if response.stop_reason == "max_tokens":
    print("Output limit reached; text may be missing")
for block in response.content:
    if block.type == "text":
        print(block.text)
```

**Follow-up actions.**

1. Choose effort by testing. A budget of 10000 tokens corresponds to no particular level, since no fixed mapping exists. The team starts at `medium` and compares two or three of `low`, `medium`, `high`, `xhigh` and `max`.
2. Audit the tool-use loop. Selecting `text` blocks is right for printing, but history is different: each `thinking` block, including an empty one, must be passed back to the API unchanged.